**Q: Setting up the Sentry autofix quickstart, I got a second Sentry sign-in. Am I right that the login I did for Claude Code's plugin and this one are separate grants?**

Yes. The quickstart in `anthropics/claude-quickstarts` uses two Sentry OAuth grants for two jobs. The credential held by Claude Code's Sentry plugin serves the setup conversation. The grant that `npm run sentry-login` saves to the Managed Agents vault serves the sessions that webhooks start. The project's `CLAUDE.md` tells Claude to explain this before the second sign-in. It also sets limits: Claude is never to inspect or copy Claude Code's credential storage, and never to put a Sentry API token in `.env`, a shell variable or the agent prompt.